Step 3 of the skill-creator analyzer's benchmark process, Analyze Cross-Eval Patterns, looks across the evals (the tests run on a skill) rather than at a single expectation. The agent asks three questions. Are certain eval types consistently harder or easier? Do some evals show high variance while others are stable? Are there surprising results that contradict expectations? The answers feed the freeform notes that the agent later writes for the user.